# Worked example: specifying `diagnose_device`

Suppose a support router hands device problems to a diagnostics subagent, and the team follows step 4 of the skill in Anthropic's single-agent-loop-kit to make that subagent a tool the main agent calls.

**The name.** The tool is called `diagnose_device`, after what it does. `call_diagnostics_agent` is the kit's example of a name to avoid. The description says when to use the tool.

**The spec.** `templates/tool_spec.md` is filled in first. One entry departs from the template: "Returns" describes a conclusion with its evidence instead of raw data. At run time the tool starts the subagent in a fresh context, gives it one brief, and returns when the subagent is done.

**The brief.** If the subagent cannot work without the device's serial number, the serial number becomes a required parameter and is passed through as given. An order id would be handled the same way for a subagent that depends on one. Free text carries the question only. The kit's reason is this: "A fact that lives in a free-text brief is a fact the main agent can leave out."

**The example value.** Pasting a real serial number into the description or schema as a sample is ruled out, because the main agent can quote it to a user. The spec describes the format or uses an id that cannot exist.

**A side effect on the router.** Before any fold has happened (a fold turns a subagent into a skill and tools in the main agent), the main agent may still be a router told never to answer the user itself. A required field such as the serial number can force it to ask the user for something. The skill permits exactly that, in one sentence of the prompt, and the edit is recorded in `change.md`.